**Q: I have two h5ad files and one of them may already be normalized. How should I get them ready for scVI integration?**

Load both, tag each with a batch, concatenate, and make sure you end up with raw counts. The scRNA-seq integration reference in the scvi-tools skill of Anthropic's bio-research plugin does it this way:

```python
import scvi
import scanpy as sc

adata1 = sc.read_h5ad("dataset1.h5ad")
adata2 = sc.read_h5ad("dataset2.h5ad")

adata1.obs["batch"] = "batch1"
adata2.obs["batch"] = "batch2"

adata = sc.concat([adata1, adata2], label="batch")

if hasattr(adata, 'raw') and adata.raw is not None:
    adata = adata.raw.to_adata()

adata.layers["counts"] = adata.X.copy()
```

The workflow runs on raw counts, so if the data is normalized, the counts are recovered from `.raw` with `adata.raw.to_adata()`. The final line stores those counts in a layer named `counts`.